Aisha is making a Windows trivia-night app. Players type messages to one another, and the app also passes its own signals, such as "next question", between computers.

The Zoom Video SDK for Windows treats these separately in `IZoomVideoSDKDelegate`, its C++ event interface. Per the Windows API reference in the Zoom plugin of Anthropic's knowledge-work-plugins repository, three chat callbacks cover new messages, deleted messages and changed chat privileges, and each takes an `IZoomVideoSDKChatHelper*` first. A deletion arrives as a message ID plus a delete type, not as a message object. Aisha's signals suit the command channel, the SDK's facility for custom signaling: `onCommandReceived` passes the sender and a command string, and `onCommandChannelConnectResult` passes a success flag.

```cpp
virtual void onChatNewMessageNotify(IZoomVideoSDKChatHelper* pChatHelper,
                                   IZoomVideoSDKChatMessage* messageItem) = 0;
virtual void onChatMsgDeleteNotification(IZoomVideoSDKChatHelper* pChatHelper,
                                        const zchar_t* msgID,
                                        ZoomVideoSDKChatMessageDeleteType deleteBy) = 0;
virtual void onChatPrivilegeChanged(IZoomVideoSDKChatHelper* pChatHelper,
                                   ZoomVideoSDKChatPrivilegeType privilege) = 0;
virtual void onCommandReceived(IZoomVideoSDKUser* sender, const zchar_t* strCmd) = 0;
virtual void onCommandChannelConnectResult(bool isSuccess) = 0;
```